An IT coordinator at a design studio, Hana, keeps a wiki note describing how one add-on is set up for installation in the studio's Anthropic organization. She no longer trusts the note and wants to read the current configuration from code.

The Anthropic TypeScript SDK gives each organization plugin an `installationSettings` resource. Its `list` method takes the plugin ID first and a params object second:

```ts
const settings = await client.organization.plugins.installationSettings.list(pluginID, { ...params });
```

This call, made on the SDK client `client`, sends GET /v1/organizations/plugins/{plugin_id}/installation_settings and returns a `PluginInstallationSettingsPageCursor` with that plugin's installation settings. Hana can compare the result with her note. The neighbouring `update` and `remove` methods differ from `list` in taking a target as the first argument.